Ideas for scenes come to Mateo, a novelist, while he waits for the bus. He wants to get a fresh conversation with Claude going on his Android phone before the thought fades, with as little tapping as possible.

The Claude Android widget handles this from the home screen. Its main chat button, marked with Claude's spark icon, instantly starts a new conversation with Claude when tapped. Mateo looks for the spark among the widget's three buttons; the other two open the camera and begin voice dictation. Since the spark button begins a new conversation, it suits the moments when he has a new idea to work through. The widget is available on Android 8.0 Oreo and above, and conversations that Mateo starts this way count toward his usage limit like every other interaction begun through the widget.